**What does the label info in an Inference hooks file frame look like?**

It lives in `file.sensitivity_labels`, which reports Microsoft Purview sensitivity labels (MIP labels). A file frame is the request Anthropic sends your AI security server for an upload that a file check covers. File checks are in beta, and Inference hooks are for Claude Enterprise organizations only.

Branch on `type`, which has four values:

- `found` carries `labels`, holding 0 to 16 entries in no set order. An empty list means Anthropic found no label.
- `unreadable` carries a `reason`.
- `not_applicable` has no `reason` field.
- `not_checked` carries a `reason`.

A file where no label turned up looks like this:

```json
{
  "type": "found",
  "labels": []
}
```

So `found` alone doesn't tell you a label exists. Check the list's length, and don't treat the first entry as special.